**Do matchers in Claude Code mods only take exact strings? I want one hook for Edit and Write, and another for all tools from my GitHub MCP server.**

Exact strings are only one option. A matcher is the filter object passed as the second argument to `on`, and each of its fields can be a value, an array of allowed values, or a regular expression. In this JavaScript, `hook` stands for your handler function:

```javascript
// One value: Bash calls only
on('tool.call', { tool: 'Bash' }, hook)
// Any value in the array: Edit calls and Write calls
on('tool.call', { tool: ['Edit', 'Write'] }, hook)
// A pattern: every tool of one MCP server
on('tool.call', { tool: /^mcp__github__/ }, hook)
```

The regular expression matches any tool whose name starts with `mcp__github__`. A Read call matches none of these three.